No new protocol behavior came with the deprecation of Roots, Sampling and Logging in the Model Context Protocol (MCP). The three features already existed, and the change amounted to labeling them as deprecated, through schema annotations and notices on their specification pages. Since nothing beyond that marking was involved, SEP-2577, the proposal created on 2026-04-14, declared that a reference implementation was not needed.